**Whether a Foundry deployment needs a mapping**

No mapping is needed when a Microsoft Foundry deployment carries the same name as the model ID, because a self-hosted Claude Managed Agents server sends that ID as the deployment name in its requests. A custom name does need one. An agent that names `claude-opus-5-6` reaches a deployment called `team-a-opus` through the entry `claude-opus-5-6: team-a-opus`, which is placed in `inference.model_id_overrides`.